For a car-repair estimating tool, a developer invents status lines from tool names, printing "calling parts_lookup" while Claude Fable 5.2 works. Mechanics want to know what the agent has found so far.

Claude Fable 5.2 writes such updates between tool calls as progress-update `thinking` blocks, which are empty at the default `thinking.display` of `"omitted"`. Two other values fill them:

- `display: "updates"` returns a short summary of each update. It is in beta and needs the `thinking-display-updates-2026-08-18` header.
- `display: "summarized"` returns the updates together with summarized reasoning.

A compact status feed for mechanics suits `"updates"`, while a debugging view that also shows reasoning suits `"summarized"`. With either value, the client has to render the non-empty `thinking` blocks that appear between tool calls, and those can replace the home-made status lines.